**Briefing: Teardown, Upgrade and Release of a Zoom Contact Center Integration**

*Basis.* This briefing summarizes guidance from the Contact Center Web 5-Minute Preflight Runbook in the partner-built Zoom plugin, which is hosted in Anthropic's knowledge-work-plugins repository. The runbook calls itself a recommended operational convention. It is not a required skill file, and `SKILL.md` is the entrypoint for the skill.

*Ending a session.* The runbook says to end the channel session and release service resources cleanly. An iOS integration has an additional duty, which is to forward app lifecycle callbacks.

*Before an upgrade.* Release notes should be re-checked for methods that have been renamed or deprecated.

*Before a release.* Zoom SDK and API names can drift from one version to another, the runbook warns. Teams should validate the current names against the docs or the raw docs before shipping. The official SDK reference is at https://developers.zoom.us/docs/contact-center/web/sdk-reference/, and the repository path for raw docs is `raw-docs/developers.zoom.us/docs/contact-center/web/`. The upgrade check and the release check both concern names, but they use different material: release notes in the first case and reference documentation in the second.

*A related failure.* Lifecycle callbacks also appear in the runbook's decision tree, which maps symptoms to causes. When a rejoin or resume fails, the tree points to a mismatch in the lifecycle callbacks or in the deep-link/scheme configuration. A team that sees this symptom on iOS can review whether app lifecycle callbacks are being forwarded and then inspect the deep-link and scheme settings.